A chat interface that shows a typing indicator needs one signal to switch it on and one to switch it off. The Claude Messages API stream supplies both, each firing a single time per message. The opening signal comes first and holds message metadata; it is `message_start`. The closing signal comes last and marks the message as complete; it is `message_stop`.

```
event: message_start
data: {"type":"message_start","message":{"id":"msg_...","type":"message",...}}

event: message_stop
data: {"type":"message_stop"}
```